**I've reviewed plenty of vendor code, and my read is that the S&P Global plugin in Anthropic's financial-services repo is Apache 2.0 with no warranty. Is that right?**

Yes, with one condition attached. The partner-built S&P Global plugin in the anthropics/financial-services GitHub repository is licensed under the Apache 2.0 License. Its README states that software under that license is distributed on an "AS IS" basis, without warranties or conditions of any kind, either express or implied. The condition is that this holds unless applicable law requires otherwise or something else is agreed to in writing. The README points readers to the License itself for the specific language governing permissions and limitations. It separately warns that generated outputs and data are not guaranteed to be correct and that LLM outputs should always be verified.